**Two `thinking` blocks in a row before a tool call**

A Claude API response from a model such as `claude-fable-5-2` can hold two separately signed `thinking` blocks ahead of a tool call. This content array comes from the beta setting `display: "updates"` (header `thinking-display-updates-2026-08-18`):

```json
[
  { "type": "thinking", "thinking": "", "signature": "EqMBCkYICxIM..." },
  {
    "type": "thinking",
    "thinking": "Tokens in auth.py last an hour. Checking whether session.py refreshes them.",
    "signature": "Es8CCkYICxIM..."
  },
  {
    "type": "tool_use",
    "id": "toolu_01A09q90qw90lq917835lq9",
    "name": "read_file",
    "input": { "path": "session.py" }
  }
]
```

The first block, with empty text, is reasoning. The second follows the reasoning and directly precedes the call it introduces, which can be `tool_use` or `server_tool_use`. That second block is a progress update.